A florist's Java order system asks Claude for greeting-card messages. Its setup code passes the API key and an old token that nobody dared to delete. With Java SDK v2 both were sent. With v3 the client is never created.

In v3, `build()` throws an `IllegalStateException` that names the two credentials:

```java
// Throws in v3
AnthropicClient client = AnthropicOkHttpClient.builder()
    .apiKey(apiKey)
    .authToken(authToken)
    .build();
```

Set just one of them:

```java
AnthropicClient client = AnthropicOkHttpClient.builder()
    .apiKey(apiKey)
    .build();
```

The limit of one applies across `apiKey`, `authToken` and `configurationProvider`. It holds on three builders: `AnthropicOkHttpClient`, `AnthropicOkHttpClientAsync` and `AnthropicBackend`. A value of `null` or an empty `Optional` isn't counted as set, so an unused token field that is `null` causes no exception.